# The life cycle of a headers helper in Claude Desktop on 3P

A managed MCP server is a connector that an organization deploys to users' devices through the `managedMcpServers` key. When such a server expects a token in a request header, Claude Desktop on 3P can obtain it from a headers helper. The helper is an executable, named in the entry's `headersHelper` key, that prints the request headers to stdout as a flat JSON object. The entry also has a `headers` key, but that key is meant for values that aren't secret, so tokens belong in the helper.

Two keys control timing. `headersHelperTtlSec` gives the number of seconds that the returned headers stay valid and defaults to 300. `headersHelperRefreshBufferSec` gives the number of seconds before expiry that the helper runs again and defaults to 60. The buffer should be larger than the time the helper typically takes to run.

Expiry is not the only trigger. An HTTP 401 or 403 from the server also makes Claude Desktop run the helper again, and it retries the request once if the headers changed. The result of a helper failure depends on timing. On a connection that is already open, Claude Desktop keeps the current headers. While the server is still connecting, Claude Desktop shows the server as needing authentication.

The helper runs under the same execution model as `inferenceCredentialHelper`, with three differences: it has a 30-second time limit, it receives no `CLAUDE_HELPER_CONTEXT`, and it cannot prompt for input. Its scope is limited in two further ways. It applies only to servers provisioned through managed configuration, and on entries that use `oauth` it never replaces the `Authorization` header.